**Establishing the no-edit baseline for a thinking block**

An empty array is the correct answer when a fresh `thinking` block goes back to the Claude API with its history intact:

```text
input_transformations: []
```

Producing that result takes two calls. A single-turn conversation first yields the block, and a follow-up sends it faithfully as the second turn, so the preserved-thinking check (block versus preceding conversation) finds a match. These calls, the mint and the honest replay, are the first two requests of the self-test in the Python script `drop_block_probe.py`.